**Is there a Claude plugin that can write and send my GoHighLevel newsletter?**

Email Marketing for GoHighLevel, a MakeBox plugin listed in the Claude marketplace on claude.com, covers that job from draft to results. You write a newsletter or campaign email with it and see the email as it looks in the inbox. The plugin saves it as a draft in GoHighLevel and schedules it only after you say yes. Once the campaign has gone out, you can see how many people opened it, clicked, unsubscribed or were not reached.